Before touching the scaffold instructions of a Claude-based mobile-app test-writing agent, its maintainer wants evidence of which ones the agent follows. A folder of saved transcripts already holds the answer.

The method is an engagement census. For each instruction, count the artifacts it demands in existing transcripts: plan-file writes, forced reasoning blocks, capped or repeated reads, per-edit suite runs, narration phrases.

The raw count needs one correction. A saved transcript may include the prompt, and the prompt contains the marker being searched for, so static text would pass for engagement. Subtract the prompt's own occurrences. In plain Python, for a transcript that holds the prompt once:

```python
corrected = transcript.count(marker) - prompt.count(marker)
```

A corrected count near zero means Claude is ignoring that instruction. A high count means the instruction is causing actions, and actions are what measured cost follows.